**API spans and destinations in Claude's OpenTelemetry tracing**

API spans are OpenTelemetry traces that are sent to destinations and cover the Messages API and Managed Agents. They are in beta only on the Claude API and Claude Platform on AWS. Destinations are added through the Admin API or the Console; on Claude Platform on AWS, the routes are Amazon's gateway with SigV4 and IAM, or the Console. SDK spans, which the SDKs emit inside the application, are in beta more widely: on those two platforms plus Amazon Bedrock, Google Cloud Vertex AI and Microsoft Foundry.